Anthropic's on-demand webinar "Enterprise Readiness: A CISO's Guide to Deploying Claude" takes up the question of how successful rollouts of Claude scale. Its position is that the strongest enterprise rollouts start with an organization's innovators, and that the strongest programs run a scoped beta with internal early adopters. The webinar sets out to explain why this is so.